Even a query about one Claude Platform workspace, grouped by one field, wraps both values in lists when written with the Anthropic Python SDK. Reading the results takes one level of nesting: `row.group.workspace_id` gives the workspace, and `row.usage.total_tokens` gives the tokens.

```python
client = anthropic.Anthropic()

rows = client.beta.organization.analytics.usage.list(
    starting_at="2026-09-01T00:00:00Z",
    ending_at="2026-09-08T00:00:00Z",
    time_bucket_width="1d",
    workspace_ids=["wrkspc_01JwQvzr7rXLA5AGx3HKfFUJ"],  # list of wrkspc_ IDs
    group_by=["workspace_id"],  # list with the singular name
)
```

In this beta-namespace Usage and Cost Analytics API call, the list of IDs goes to `workspace_ids`, and the list holding `"workspace_id"` goes to `group_by`.